**How to Set a Zoom Meeting Time for Another User**

These steps use the conventions in the API Architecture guide of the Zoom plugin, a partner-built Claude plugin in anthropics/knowledge-work-plugins.

1. **Send the token.** Zoom requires a Bearer token on all REST API requests, in this header:

```
Authorization: Bearer {access_token}
```

2. **Confirm that the app may act for this user.** Zoom users with Schedule Privilege or role-based access can act on behalf of other users. When the app touches the resources of someone other than the user who installed it, that person must have authorized shared access permissions.

3. **Choose a time format.** Zoom uses ISO 8601 in two variants. A Z suffix, as in `yyyy-MM-ddTHH:mm:ssZ`, means UTC. Without the Z, the value is local time and is read with the `timezone` field.

4. **Write the body.** With UTC, no `timezone` field is sent:

```json
{
  "topic": "Team Meeting",
  "type": 2,
  "start_time": "2025-03-15T17:00:00Z",
  "duration": 60
}
```

To use local time instead, send `"start_time": "2025-03-15T10:00:00"` together with `"timezone": "America/Los_Angeles"`.

5. **Handle a refusal.** If shared access was never granted, the API returns this error:

```json
{
  "code": 403,
  "message": "authenticated user has not permitted access to the targeted resource"
}
```

The resolution is to direct the user to enable shared access permissions in their Zoom settings.

6. **Recheck the format before reporting.** Some Report APIs accept only UTC, so look up the accepted format in the endpoint reference for each one.